The pattern `r"<intent>(.*?)</intent>"` captures the label between the intent tags of Claude's reply in Anthropic's Python ticket routing code. `re.search` applies it, with `re.DOTALL`, to `summary_and_intent`, the reply text. The captured group is stripped of surrounding whitespace, and a missing tag gives an empty string instead of an error. The summary is extracted the same way with `<summary>` tags.

```python
intent_match = re.search(r"<intent>(.*?)</intent>", summary_and_intent, re.DOTALL)
intent = intent_match.group(1).strip() if intent_match else ""
```